**Does `mcp_server_name` want the server's URL? I'm wiring an MCP server into a Claude Managed Agent with the TypeScript SDK and can't tell what to put there.**

It wants the name, not the URL. `mcp_server_name` must match the `name` you gave the server in the agent's `mcp_servers` array. Adding an `mcp_toolset` entry with that name to `tools` is how the agent gets the tools of the declared server:

```typescript
const agent = await client.beta.agents.create({
  name: "MCP Agent",
  model: "claude-opus-5-6",
  mcp_servers: [
    { type: "url", name: "my-tools", url: "https://my-mcp-server.example.com/sse" },
  ],
  tools: [{ type: "mcp_toolset", mcp_server_name: "my-tools" }],
});
```

`"my-tools"` appears twice, once where the server is declared and once where its toolset is added. If you rename the server, update both strings. Credentials for the server go in a vault attached to the session.